By default, a project in Claude Code Projects (public beta) has access from your other projects turned off. On Pro, Max, and Ultra plans you can change that one project at a time. Opening a project exposes its project conversation, threads, files, and instructions, and sometimes its project memory, to Claude working in every other project you have. Claude there also gains the ability to stop, rename, archive, and restore the opened project's threads. The setting that controls this is **Let Claude access this project from elsewhere**.